Before shipping a Mac app with embedded Zoom meetings, a tech lead reviews a pull request in which a teammate signs inside the desktop code and saves tokens in a committed settings file. He wants to know whether Zoom integration guidance supports sending it back. The Zoom plugin in Anthropic's knowledge-work-plugins repository has a macOS Meeting SDK environment variables reference with two notes that apply. The first is "Keep signing on backend." The second reads: "For desktop distribution, keep runtime token handling outside checked-in configs."

The first note fits the reference's description of `ZOOM_SDK_SECRET` as the server-side signing secret. So the lead asks for two changes: move signing to the team's backend, and take runtime token handling out of the config files that are checked in, since this app is distributed to desktops.